`skills` is the body parameter of the beta Update Agent endpoint for Claude Managed Agents on Amazon Bedrock that lists folders of skills. It is a full replacement and has a maximum of 20 entries. Omitting `skills` preserves the existing list, and an empty array or null clears it. In the agent object that the endpoint returns, a folder appears like this:

```json
"skills": [
  {
    "path": "/workspace/skills",
    "type": "sandbox_path"
  }
]
```